**What does `/asana-setup` actually do in Claude Code?**

It guides you through the one-time setup that connects Claude Code to Asana's V2 MCP server. The command belongs to the Asana plugin in the anthropics/claude-plugins-official repository on GitHub. The steps that Claude prints cover creating an OAuth app in Asana, running `claude mcp add` to add the server, and then authenticating and verifying the connection.

The command accepts one optional argument, `[client_id]`, which is your Asana OAuth Client ID. When you supply it, Claude substitutes it for the `YOUR_CLIENT_ID` placeholder in the printed `claude mcp add` command. When you leave it out, the placeholder stays in the printed command.